A task, a set of criteria and, if you want one, an iteration cap: those are the ingredients of graded work in Claude Managed Agents (beta). Put the task in the `description` string. Put the criteria in `rubric`, which is never optional. Leave out the integer `max_iterations` to get 3 iterations, or pick a value up to 20. All of them travel in one event whose type is `"user.define_outcome"`, shown here as a Python dict that relies on the default cap and refers to an uploaded rubric file:

```python
{
    "type": "user.define_outcome",
    "description": "Build a DCF model for Costco in .xlsx",
    "rubric": {"type": "file", "file_id": rubric.id},
}
```